**Q: We have runner setups with specific repos already warmed up. How can a Claude Code `spawn-runner` hook tell which repository a session needs?**

The orchestrator, which runs the hook once per spawn request, supplies three variables:

- `CLAUDE_RUNNER_PRIMARY_REPO_URL` is the URL of the session's first git source, useful for routing to a runner with that repository pre-warmed. It is empty when the session has no git sources.
- `CLAUDE_RUNNER_PRIMARY_REPO_REVISION` is that source's branch, SHA, tag or full reference name. It is empty when unspecified.
- `CLAUDE_RUNNER_REPO_SOURCES` is a JSON array of `{url, revision}` covering all git sources, for routing on a secondary repository. It is empty when there are none.

These belong to on-demand runners in self-hosted environments, in public beta on Team and Enterprise plans.